A typo slipped into the prompt text of a bakery chain's recipe-scaling plugin, and the developer wants to fix that one line inside last Tuesday's upload. The Plugins API for Claude Enterprise organizations does not allow that. Each upload creates a plugin version, an immutable snapshot of the plugin's files, so the corrected files go up as a separate version and Tuesday's snapshot stays exactly as it was.

The API describes a version with an object whose `type` is `plugin_version`. Its `id` begins with `pluginver_`, and `plugin_id` points to the plugin it belongs to:

```json
{
  "type": "plugin_version",
  "id": "pluginver_01Jd5sK2nQ8wE4rT6yU1iO3p",
  "plugin_id": "plugin_01Hq3vX8kZcN2mB7pR4tY9wL"
}
```

The excerpt omits the object's other fields. Calls need an Enterprise Admin API key, and the API is unavailable to Claude Console organizations and to organizations with HIPAA readiness enabled.